Tired of clicking through permission requests during long tasks, a policy analyst hunts for an option he has heard about that approves steps for him. He cannot select it. The feature is Auto mode, which Cowork in Claude Desktop shows as **Automatically approve**, and in Claude for Government members cannot switch to it by default.

Only an administrator can open it up, by setting **Auto mode** to **Allowed** on the Config page. Claude Desktop then offers it in Cowork and in Code sessions, and members can switch the Claude Code command-line tool to it. The change also makes new Code sessions in Claude Desktop 2.9939.2 or later and new interactive command-line sessions in 2.1.283 or later start in Auto mode on models that support it, unless another mode is chosen.

Cowork does not offer a bypass-permissions mode.